Two designers at a furniture company disagree about a supplier, and their manager searches for what has been said. The results share a topic and many of the same words. If they were folded into one item, she would never see that there was a disagreement.

The knowledge-synthesis skill in Anthropic's enterprise-search plugin merges duplicate results, but it also tells Claude when not to deduplicate. Results stay as separate items in four cases: the same topic is discussed but with different conclusions, different people express different viewpoints, the information evolved meaningfully between sources (v1 vs v2 of a decision), or different time periods are represented.

The designers' messages fall under the second case, so each view appears as its own item. A first version of the supplier decision and a revised one would also be kept apart.